**`display_name` and `metadata` on a vault credential**

`display_name` and `metadata` are optional body parameters of the Claude API's beta endpoint `POST /v1/vaults/{vault_id}/credentials`, which creates a credential in a vault. `display_name` gives the credential a human-readable name of up to 255 characters, and it may be null. `metadata` attaches arbitrary string key-value pairs: at most 16 pairs, with keys up to 64 characters and values up to 512 characters.

```json
{
  "auth": {
    "type": "static_bearer",
    "token": "YOUR_TOKEN",
    "mcp_server_url": "https://mcp.example.com"
  },
  "display_name": "Issue tracker token",
  "metadata": { "team": "platform" }
}
```